Which test cases deserve a careful look when there is time for only a few dozen? A developer of a hotel concierge chatbot on the Claude API has been reading whichever ones appear at the top of the file, and all of them concern breakfast hours.

An eval audit handles this with a sampled close read. Draw between 20 and 50 cases. When cases carry tags, stratify across the first one, `tags[0]`, which means drawing from each group, such as dining, transport and housekeeping. When no such tag exists, pick uniformly at random. The per-case quality checks, such as whether the success criteria are unambiguous, are applied to that sample.

If a coding assistant does the close read, the developer should still read a handful of raw cases herself, since human eyes catch things no checklist does.